**Old EFS bucket never turned to "Failed last check", so its access is fine, right?**

*A teammate edited permissions on a bucket our workspaces no longer use. The Claude Console still says Draining, which I took as a good sign.*

That label can't confirm it. With customer-owned storage for Enterprise Frontier Safeguards (EFS, in beta), **Draining** means that no workspace uses the bucket now but one did before. The bucket keeps showing **Draining** even when it fails Anthropic's check, so a broken permission won't change what you see. While a bucket is **Draining**, you must keep both the bucket and Anthropic's access to it. Review your teammate's edit, and if it removed Anthropic's access, restore that access.